"Claude for Security Leaders, Level 2: From Findings to Fixes at Scale" is a workshop from Anthropic. It is held virtually, lasts 90 minutes and is free to attend. Anthropic lists it on multiple dates. The intended audience covers both security individual contributors and security leaders, and Anthropic introduces the workshop with the line "Run security with Claude, not just a scan."